An IT administrator has been asked to write a short inventory of what a billing integration brings into Claude before the sales team adds it. For the Chargebee plugin in the Claude marketplace, the count is 24 listed tools. Two of them are agent tools: `docs_explanation_agent_as_tool` and `code_generation_agent_as_tool`. The remaining 22 are lookup tools, and each name begins with one of six prefixes that groups it by subject. The `customer_lookup` group has four tools, `data_lookup` has two, `products_lookup` has eight, `subscription_lookup` has three, `payment_intent_lookup` has one and `invoice_lookup` has four. In each lookup tool's name, a hyphen joins the prefix to the rest, as in `invoice_lookup-list_invoices_tool`. His inventory can therefore record two agent tools and six lookup groups.